`organization_id`, a query parameter of the Claude Enterprise Plugins API endpoint Get Plugin Version, is restricted for most keys. Only a `read:org_audit` or `read:compliance_org_data` key created for all of a parent organization's linked organizations can use it to point at a child organization. Any other key may pass only the ID of its own organization. Passing a different organization with such a key returns a 404.